**From an idea to a booked trip in one workflow**

Sam wants a week in Barcelona. Done by hand, that means finding free dates, recalling what he liked in Spain before, comparing fares and hotels, checking the weather, booking, blocking the calendar and mailing the details.

An AI application connected to several Model Context Protocol (MCP) servers can chain these steps using the three server building blocks. A prompt is a template the user invokes, here "Plan a vacation". Resources are read-only context, here calendar availability and travel history. Tools are functions the model calls and a server runs.

Guided by the prompt and informed by the resources, the model calls `searchFlights` and `searchHotels` on the Travel Server and `checkWeather` on the Weather Server. It then calls `bookVacation` on the Travel Server, which asks Sam to confirm, and `createCalendarEvent` and `sendEmail` on the Calendar/Email Server. The application requests his approval where necessary.